A yoga studio manager already uses Poptin to place forms on the studio's website. He is considering a Claude plugin to help rewrite his class signup form and wants to know whether it takes account of the tool he has. Form Design & Copy, the plugin from Automations.app in the Claude plugin marketplace, includes guidance for Poptin embedded forms, meaning forms set into a web page. The listing describes that guidance as optional, an addition to the plugin's main work of designing website forms and writing form copy with its 12 skills. The manager can draw on the Poptin embedded-form guidance for his signup form, while a studio owner who does not use Poptin can leave that part aside.